# Design note: how admin controls divide choices in Claude Desktop 3P deployments

Two Claude Desktop releases in mid-2026 gave administrators of third-party (3P) deployments controls that each cover a narrow area.

**Tool approvals.** `mcpPersistentAlwaysAllowEnabled`, a managed configuration key from v1.24012.9 (2026-07-24), targets one kind of approval. Admins can use it to disable the persistent "Always allow" choice for MCP tools, while users keep session-scoped approvals.

**Local commands.** From v1.25927.0 (2026-08-04), each user was asked once to consent when the bootstrap configuration, which a bootstrap server delivers, contained settings that run local commands. Credential helpers and local connectors are examples. An admin can accept for everyone by setting `trustBootstrapLocalExec` to `true`. The default is `false`, and only MDM (device management) or a local configuration file can supply the key. It became `trustBootstrapDelivery` in v1.26832.0, with the old name still working.

**User-made skills.** `skillCreationEnabled` (v1.25927.0) is on by default. Setting it to `false` hides the places where users create and upload skills and also disables Claude's skill-creation tools. The Setup window lists it under workspace restrictions.

**GitHub scope.** The built-in GitHub connector, added to `managedMcpServers` in v1.25927.0, is enabled by setting `server` to `github` and supplying your own GitHub OAuth app client ID with the device flow enabled. `readOnly` offers read tools only, `toolsets` picks which toolsets load, and `host` targets a GitHub Enterprise Server instance. The Setup window can configure it too.

**What the Cowork switch leaves alone.** Projects, added in v1.25927.0 to organize Chat conversations, stays available when an admin has turned the Cowork tab off. Users can still create a project, start a chat inside it, or move existing chats in.